Whether a Go project uses Go modules, spans a multi-module workspace or relies on GOPATH, it falls among the modes supported by Claude Code's integration with the official Go language server. That integration comes from the Go LSP (gopls) plugin, which is listed in the Claude plugin marketplace.